**Judging a candidate after a long pause**

When tuning of a Claude-powered app resumes after a gap, or after the environment has shifted, the old baseline number may differ from what the same code would score today; a drift of a few points is common. An edit measured against that number could look better or worse than it is. The remedy is to score the app without the edit next to the candidate and gate on that run, the no-change control.